Late in the evening, a sell-side associate recalculates a published forecast, lands 8% away from it, and cannot tell whose number is wrong.

That gap is one of three red flags named in `calculation-standards.md`, in the pitch-deck skill of Anthropic's Pitch Agent plugin (anthropics/financial-services). A projection more than 5% away from the stated figure likely reflects a different base year, a different compound annual growth rate (CAGR), or rounding. A valuation multiple that differs likely reflects a different metric definition, such as LTM (last twelve months) vs. NTM (next twelve months), or Revenue vs. Net Revenue. A consensus that differs likely means the original authors excluded certain data points or treated outliers differently.

When doubt remains, the file's instruction to Claude is: "Note the discrepancy in a footnote and show your calculation methodology."